**The script-coverage tool's count is higher than the visible text**

A screenplay-feedback service sends scripts to a slow pacing analyzer through async tools on the Claude Messages API. Before each request it runs token counting, and the total exceeds what the developer expected from adding up the messages.

Token counting is supported with async tools, by the same rules as a Messages request. The count covers items that are easy to overlook in a manual tally:

- the wait tool declared in `tools`
- the text that the API adds to results
- any call that Claude still receives after a compaction summary

The difference is therefore not necessarily a bug. For sizing decisions, the service submits the request to token counting with its wait tool and results included, and relies on that total instead of its own sum.